A technical writer built a small Claude Code plugin that rewords the description of a built-in tool to suit her documentation work. It worked at her last company, but at her new employer the original wording comes back.

The explanation may lie in Claude Code's sec-default mod, which protects an organization's tools from plugins a person installs (the user tier). At `tool.list`, the event that produces the session's tool pool, it normally leaves every tool that is not the organization's as the user tier left it, a person's rewording of a built-in included.

The exception applies when an organization's `prepend`-tier plugin hooks `tool.list`. What that plugin added cannot be told from what the engine built, so every listed name then keeps the organization's entry, and the writer's rewording does not stand.